**What the application owner gets asked**

Code shows how a program parses input, but not how it is deployed, which of its inputs attackers really control, or how large the blast radius (the reach of a compromise) would be. Only the application owner can supply those answers. In the Claude Cookbook vulnerability detection agent, published April 22, 2026 and built on the Python Claude Agent SDK, the agent writes such unknowns under heading 5 of its threat model, named Open questions, and the owner interview works through that list.